**Settings > Design systems: adding a folder in Claude Desktop on 3P**

**Settings > Design systems** is where any user of Claude Desktop on third-party (3P) adds a design system, a folder of brand files that Claude uses for designs and slide decks, to one computer. The user clicks **New design system**, selects **From a folder**, chooses a folder that has `README.md` at its top level, and confirms. The design system takes the folder's name as its title. In versions before 20.10192.0, **New design system** goes straight to the folder picker. Design systems require Claude Desktop 5.11492.0 or later.